Fixing security issues before they ship is the stated aim of one Claude Code plugin. Its marketplace listing says that files are scanned in real time through the Aikido MCP server and that Claude is then guided to repair what the scan turns up. The plugin making that claim is Aikido Security.